Anthropic's Small Business chain-seams guide says to save a report definition either way, whether or not the runtime offers real scheduling. Saving is the part that does work, and it is what makes a later rerun cost nothing. For how to do it, the guide points to the saved-reports pattern in the `report-builder` skill, noting that this pattern also handles the read-only-folder case honestly.